The `web_fetch` tool on the Claude API, which retrieves webpages and PDF documents for Claude, runs a security check called URL validation on each address it is asked to fetch. The address must already be present in the conversation context. Three origins qualify by default: a user message, the result of a client-side tool, and the result of an earlier web search or web fetch call. An address with none of these origins is not fetched.